Every sub-feature of Claude Managed Agents falls under one shared restriction, whatever the sub-feature does. One of them is the beta capability that has scripts wait on tool results so the agent can go on talking, known as async tools. For async tools, as for the rest of Managed Agents, the restriction reads: not eligible for HIPAA.